An advisor with an accounting background reads a brief and wants to trace each tax number to its origin. She also spots a figure for next year and asks whether it is final.

The estate-and-tax-brief skill in Anthropic's Claude for Financial Advisors plugin has a rule for both concerns: "Cite, never compute." Every figure in the tax look-back is one the connected system reported for the applicable tax year. Claude attributes it to the return or report section an advisor would recognize, with wording such as "the 2024 federal return shows." Claude never recomputes, estimates or fills in a tax constant, such as a bracket table or standard deduction, that it wasn't given. If a constant for a future year comes back projected rather than published, Claude must say so explicitly wherever that constant appears.